Fatima is finishing a Model Context Protocol proposal that touches how clients sign in to servers. She wonders whether the testing rule obliges her to add an extra security test suite on top of everything else.

SEP-2484 (created 2026-03-27, Final), which requires conformance tests before an in-scope Standards Track proposal (SEP) reaches `Final`, imposes no such suite. It does not mandate security-specific coverage beyond what the underlying SEP's MUSTs require, and it lists no direct security implications of its own. If Fatima's SEP contains a MUST about an auth flow, that requirement gets a row in her traceability file, `sep-NNNN.yaml`, as a check or a documented exclusion like any other.

Such tests are still useful. Conformance tests that exercise auth flows, input validation or transport security improve the ecosystem's security posture by catching regressions.